**Is there a Claude plugin for olympiad-style math problems?**

Yes. Math Olympiad is a plugin listed in the Claude marketplace on claude.com, and its stated purpose is solving competition math. The listing names three contests as examples of the problems it targets: the IMO, the Putnam and the USAMO. Its page is at https://claude.com/marketplace/plugins/math-olympiad and includes a "View source" link for the plugin's source. The listing's description opens with "Solve competition math (IMO, Putnam, USAMO) with adversarial verification that catches what self-verification misses." In other words, the plugin pairs solving a problem with a check in which fresh-context verifiers attack the proof.